"Show accounts that haven't engaged in 90 days" is a request about accounts the user already has in Common Room. So is "Which of my accounts are showing buying signals?" For both, the decision table in the Prospector usage guide of the partner-built Common Room plugin (GitHub repository anthropics/knowledge-work-plugins) names the same likely object type, the one that holds existing workspace accounts rather than net-new companies: `Organization`.